**Q: I've got Google Drive and a local MCP server hooked up to Claude on my Max plan, with Model Improvement on. Is all of that going into training?**

No, raw connector content is excluded. On Claude Free, Pro and Max, including Claude Code used from those accounts, the chat and coding session data that Anthropic may use to improve its models leaves out raw content from connectors such as Google Drive. Remote and local MCP servers are both covered by that exclusion. Watch for one exception: data that is directly copied into your conversation with Claude may be included. If you paste a paragraph from a Drive document into the chat, for example, that paragraph may be part of the data used.